**I've used image editors that subtly alter faces. If I make a side-profile version of my avatar for a QuickDesign video, I should check it's still the same person before rendering, shouldn't I?**

Yes, and the QuickDesign UGC video pipeline requires it. The pipeline says not to skip the identity check on angle-shifted reference images, which are edits of the original avatar image showing the person from a new angle. Its reason is that nano-banana-2, the model that makes those edits, occasionally drifts the face on hard angle changes. When the face has drifted, regenerate the edit before sending it to Seedance 2.0 as that segment's `--reference-image`. The check therefore comes before the segment is submitted.